**The classification evaluation in Anthropic's claude-cookbooks repository**

Anthropic's claude-cookbooks repository on GitHub includes a guide, under `capabilities/classification`, on using Claude for classification tasks. Its particular focus is scenarios with complex business rules and limited training data. The guide has three parts: `guide.ipynb` is the main tutorial notebook, `data/` holds data files for examples and testing, and `evaluation/` holds evaluation scripts that use Promptfoo, a tool that calls language models with a set of prompts and tests their responses.

One file, `promptfooconfig.yaml`, orchestrates the evaluation. It defines the prompts to load, the providers (the language models to call), the tests to apply, a transform for the responses, and the path of the output file. An initialized copy is already in the `evaluation` directory, so the setup command `npx promptfoo@latest init` does not need to be run.

The prompts come from `prompts.py`, and there are 3 of them, the same ones that the notebook uses. The functions in `prompts.py` are identical to the notebook's with one difference: a notebook function calls the Claude API, whereas its counterpart in `prompts.py` only returns the prompt. Promptfoo takes over the remaining work of calling the API and storing the results.

Promptfoo can import prompts in many formats, and the cookbook chose Python prompt functions for a specific reason. Retrieval-augmented generation (RAG) requires the VectorDB class, which is defined in `vectordb.py`, and writing the prompt functions in Python lets the evaluation reuse that class.